# Decision Guide: When an Order Meets a Vendor Minimum

A minimum order quantity (MOQ) is the smallest order a vendor will accept. The inventory-planner skill in Anthropic's small-business plugin (repository anthropics/knowledge-work-plugins) gives Claude a sequence for handling one.

**Does the minimum apply to the line or to the shipment?** According to the skill's velocity-and-reorder reference, an MOQ is almost always a floor on the whole vendor order, set as a dollar or unit amount per shipment. It is rarely a floor on each line.

**Does the order total clear it?** The total is checked first. Three items that each fall short on their own may clear the minimum together. Splitting one line to hit a shipment minimum orders stock nobody needs.

**Is the order still short, with a vendor that will not ship?** The choice then belongs to the owner. Claude presents the excess units, the excess dollars and the excess days of stock needed to clear the minimum, all three every time. The rule is stated without exceptions: "Never silently round an order up to a vendor minimum."

The skill's sample message shows the form:

```
Ferguson's minimum is USD 1,000. The order as sized comes to USD 888.
Clearing the minimum means one more case — 40 filters, USD 148, about 10 extra
days of stock at the 4.1/day rate.
Order the extra case, hold the order until the next item comes due, or
split it across two vendors?
```

Here the excess is 40 units, USD 148 and about 10 days. The message closes with three options: buy the extra case, wait until the next item comes due, or divide the order between two vendors.